**`stream=True` as the companion to a large `max_tokens` (Anthropic Python SDK)**

`stream=True` sends a request from the Anthropic Python SDK through the streaming Messages API, which is worth considering for longer-running requests. A large `max_tokens` value without streaming is the combination to avoid. On some networks, a connection that stays idle for a certain period might be dropped, and the request can then fail or time out with no response received from Anthropic.

```python
from anthropic import Anthropic

client = Anthropic()

stream = client.messages.create(
    max_tokens=1024,
    messages=[{"role": "user", "content": "Draft a project proposal."}],
    model="claude-opus-5-6",
    stream=True,
)
```